**Q: To keep IDs out of my `.tf` files, can the Anthropic Terraform provider take `organization_id` and `workspace_id` from the environment or my profile?**

It can't. The provider reads those two arguments from the provider block and nowhere else.

The similar names are misleading. `ANTHROPIC_ORGANIZATION_ID` and `ANTHROPIC_WORKSPACE_ID` are federation environment variables, and they belong to the credential. A profile file's settings of the same names do too: a profile's `workspace_id`, for instance, names the workspace to sign in to. None of them populates the provider arguments.

On the Claude API, `organization_id` is required and `workspace_id` is optional, so declare them in the block:

```hcl
provider "anthropic" {
  organization_id = "00000000-0000-0000-0000-000000000000"
  workspace_id    = "wrkspc_00000000000000000000000"
}
```